While writing an admin panel, Kenji has to show and edit the Google-related settings attached to one person's record on Claude Platform. He searched the top-level Python methods for that record type and saw nothing that mentioned Google.

The methods are nested deeper in the Anthropic Python SDK's beta user profiles resource, at `client.beta.user_profiles.providers.google.data_controls`. There are two of them. `retrieve(user_profile_id)` reads the data controls with a GET request, and `update(user_profile_id, **params)` changes them with a POST request. They share the path /v1/user_profiles/{user_profile_id}/providers/google/data_controls.

```python
# client: Anthropic Python SDK client; params: the request parameters
controls = client.beta.user_profiles.providers.google.data_controls
current = controls.retrieve(user_profile_id)
changed = controls.update(user_profile_id, **params)
```

Each call returns a `BetaGoogleManagedDataControls` object, so Kenji's panel can use one rendering function for the result of a read and the result of an update.